A contributor who conspicuously marks a message "Not a Contribution", or otherwise designates it that way in writing, keeps it outside what counts as submitted to Anthropic, PBC. Without that designation, electronic, verbal, and written communication sent to the company or its representatives counts, including on mailing lists, source code control systems, and issue trackers managed by or for Anthropic to discuss and improve the products it owns or manages (the "Work"). This is the definition of "submitted" in the Anthropic Terraform project's Individual Contributor License Agreement (CLA) v2.2.